**Who used Claude at Smartsheet, and for what: a comparison**

Smartsheet, which makes a work management platform, deployed Claude to several groups in early 2026. The table compares what each group did, using figures from the Smartsheet case study on claude.com. The Smartsheet MCP Connector named below lets users manage Smartsheet work from a Claude conversation.

| Group | Means | Reported result |
|---|---|---|
| Connector users | Smartsheet MCP Connector | 48% of usage went beyond querying data |
| 500+ engineers | Claude Code | 3x more code shipped and 31% more pull requests merged than peers on the same teams |
| IT support | Claude-powered agents | 30% of helpdesk tickets handled automatically |
| Corporate social responsibility team | Smartsheet MCP Connector | 3,200+ nonprofit applications evaluated in under an hour |

The figures rest on different baselines. The 3x and 31% results compare Claude Code users with teammates, whereas the 5 to 7x reached by the highest-performing engineers compares them with their own previous output. The 28% drop in cycle time applies to the engineering organization as a whole.

Several uses emerged without direction. Connector users discovered 27 distinct capabilities by conversation alone, having had no documentation or training, and they created sheets, updated rows and flagged risks. "That's not chat," said Drew Garner, SVP of AI & Data Platform. "That's execution." The nonprofit review was also unplanned and appeared within days of the connector's early access launch.

Other functions found their own applications. A technical account manager built a predictive churn scoring pipeline that connects Snowflake health data to Smartsheet, and sales teams scaled personalized outreach.